# Two ways to resume a threaded turn, compared field by field

A message thread lets the Claude API hold earlier content on the server. When the thread's requests also enable Resumable Messages (beta), a paused turn is normally resumed with a short continue request. After a `thread_` error, it may have to be resumed with the full conversation instead, either in a new thread or with no `thread` field.

| Part | Continue request | Full-conversation resume |
|---|---|---|
| `system`, `tools` | Omitted | Included |
| `messages` | Empty | Earlier turns plus the complete blocks |
| Token | From the latest paused response | The same token |
| Beta headers | `message-threads-2026-08-12` and `resumption-2026-10-08` | The same headers |

The short form points at the most recent paused response:

```json
{
  "model": "claude-opus-5-6",
  "max_tokens": 32768,
  "messages": [],
  "thread": { "type": "continue", "previous_message_id": "msg_01XFDUDYJgAACzvnptvVoYEL" },
  "resumption": { "type": "enabled", "token": "Er0BCkYIBxgC..." }
}
```

Both headers belong on every request of the thread, not only on the resuming one. Opening a new thread gives no extra freedom: the restriction on which fields can change applies there as well.

The error decides which guide to follow. An `error_code` beginning with `thread_` goes to the thread error table. A `resumption_` code, a 429 or a 5xx goes to Resumable Messages troubleshooting. If working through a `thread_` error hands you a newer response, treat it as the next response of the turn, and when that response paused, switch to its token.

Both forms need a token, and a response on a thread might not receive one. Check for it before building either request, and follow the no-token guidance when it is missing.